`betas` is the optional argument of the Anthropic Terraform provider's `anthropic_beta_claude_tag_slack_workspace` resource, typed as a List of String. Its values are sent in the `anthropic-beta` header, in addition to `experimental-claude-tag-2026-10-21`, which is always sent, and the provider's own `betas`. A change to only this list updates the resource in place. If the API stops accepting a value, correct the list and run:

```
terraform apply -refresh=false
```